Suppose a Claude Enterprise team shares a Claude Code settings file that names a private project. For any teammate who can't open that project, the usage isn't counted toward it, because Claude Code and Cowork usage on a person's own computer requires access to the project. Two fixes exist. Sharing the project with everyone who uses the file works, though they can all then see what's inside. Using a separate project purely for spend tracking avoids that. Left unfixed, the usage appears as "No tag" when grouped by a tag, or as "Not in a project."